Suppose a team agrees on a convention out loud and never records it, or settles a decision in a Slack DM (direct message). Claude can't see either one when someone later tags it in through Claude Tag. Had the team written the convention or decision down in the open, as it might write up a postmortem, the text would be context Claude Tag can use. Spoken knowledge and DM-only knowledge stay out of its view.